`fusion_default` is the label for library feeds that the CAM path runs on when a plant has no cutting data of its own, and such hours sit at rung 4 (first principles) of the hours ladder. The feature path cannot time a cut without that data, which also puts the operation at rung 4. If Autodesk Fusion or its Manufacturing workspace is what is missing, only the feature path runs, the internal sheet records this, and no toolpath check is claimed. These fallbacks belong to quote-build in Anthropic's Claude for Manufacturing plugin.